**New to the Claude API here. Is there a fee every time Claude calls one of my functions?**

Client-side tools, the ones run on your side, are priced like any other Claude API request, so you pay for tokens. A tool use request's price has up to three parts:

1. All input tokens sent to the model, including those in the `tools` parameter where you define your tools.
2. The output tokens the model generates.
3. For server-side tools, additional usage-based charges.

The third part is where a separate fee can appear. Web search is an example of a server-side tool: it charges per search performed, in addition to tokens. For your own functions, budget for input and output tokens at the prices of the model you chose.